**`RefTarget` as the preferred targeting style**

`RefTarget`, the `{"type": "ref", "ref": "ref_2"}` form of target in the Claude API's browser use tool (`browser_toolset_20260801`), is the better choice wherever a page has a usable accessibility tree. A reference survives the layout shifts and reflows that make pixel coordinates fragile. It also reaches controls that are hard to click with a pointer. Supported models such as `claude-opus-5-6` use both references and coordinates, switching according to what the page exposes; your prompt and the results your executor returns steer that choice.